The payload of `span.outcome_evaluation_start` in Claude Managed Agents (beta) includes `outcome_id` and `iteration`. The first identifies the outcome, a task that a grader scores against a rubric. The second says which iteration the grader has begun scoring, and it is 0-indexed. An outcome whose artifact meets the rubric on the grader's very first pass therefore closes with a `span.outcome_evaluation_end` event that contains these values:

```json
{
  "type": "span.outcome_evaluation_end",
  "result": "satisfied",
  "iteration": 0
}
```